The geothermal energy example in Claude Academy's course on Claude with Google Cloud's Vertex AI shows what a direct prompt looks like, that is, an instruction rather than a question. The weaker version asks, "I was reading about renewable energy and geothermal energy sounds neat. What countries use it?" The better version instructs Claude: "Identify three countries that use geothermal energy. Include generation stats for each."